Halfway through a coding session in Claude Code, a freelance web developer needs the design brief that his client's team shares in Box. The project folders there are also untidy, and he has teammates to coordinate with. Each trip to another window breaks his concentration.

The Box plugin, listed in the Claude plugin marketplace on claude.com, addresses this interruption. According to its listing, the plugin lets users work with their Box content directly from Claude Code, and it names three everyday activities: searching files, organizing folders and collaborating with a team. The listing says these happen "without leaving your workflow." For the developer, that means looking for the brief and sorting the project folders from Claude Code, where he is already working. The plugin's page is https://claude.com/marketplace/plugins/box.